Ravi, an operations engineer at an online fitness studio, is deploying a bot that reads live Zoom class streams. He wants different timeouts in testing and in production without editing code each time.

The RTMS (Real-Time Media Streams) bot guide in the partner-built Zoom plugin, in Anthropic's anthropics/knowledge-work-plugins repository, recommends loading retry settings from environment variables in production. Its `loadConfig()` function parses each variable as an integer and falls back to a default, as this excerpt shows:

```javascript
function loadConfig() {
    return {
        connection_timeout_ms: 
            parseInt(process.env.RTMS_CONNECTION_TIMEOUT_MS) || 10000,
        connection_max_attempts: 
            parseInt(process.env.RTMS_CONNECTION_MAX_ATTEMPTS) || 5
    };
}
```

The full function reads eight variables: `RTMS_CONNECTION_TIMEOUT_MS`, `RTMS_CONNECTION_MAX_ATTEMPTS`, `RTMS_CONNECTION_RETRY_DELAY_MS`, `RTMS_RECONNECT_MAX_ATTEMPTS`, `RTMS_RECONNECT_BASE_DELAY_MS`, `RTMS_KEEPALIVE_INTERVAL_MS`, `RTMS_KEEPALIVE_TIMEOUT_MS` and `RTMS_WEBHOOK_WAIT_TIMEOUT_MS`. Because unset variables take their defaults, Ravi exports only what differs, such as `export RTMS_CONNECTION_MAX_ATTEMPTS=2` to fail fast in development.